**Intake form for "no sign-up dialog box" tickets, with notes for agents**

Use this form when a customer adds our Claude connector and isn't offered **Continue with Claude**. The dialog box comes from sign-up from a connector, part of the signing in with Claude beta.

*Before contacting the customer:* confirm that Anthropic has turned the dialog box on. If the change is under 2 hours old, ask the customer to try again later. Otherwise, collect the answers below, which cover the account, the connector, and the place of connection.

| Question | Answer that explains it | Note |
| --- | --- | --- |
| Which kind of organization are you in? | Claude Enterprise | Expected. Our connector's test page is an exception that can show it to Enterprise accounts. |
| Were you adding it for your entire Team organization? | Yes | Members see it at their first connection. |
| Does an admin manage how members sign in to the connector? | Yes | No dialog box. |
| Did you already have the connector and finish signing in to our product? | Yes | Remove it and add it again. |
| What does the button say? | **Reconnect** or **Re-authorize** | Can follow a failed connection. |
| How did you add our server? | As a custom connector | No dialog box. |
| Which app did you use? | Claude for iOS or Claude for Android | No dialog box. |
| Did it arrive in a plugin with other connectors? | Yes | It can still appear during the plugin's setup. |

A plugin is a bundle of connectors and tools. The table lists known cases and isn't exhaustive.